Sales staff at a company that supplies Claude API access to e-learning startups want a permanent demo account. Their idea is to connect the company's own Claude organization as though it were a customer and run every demo through it.

Whether that works depends on the app's status. The company uses Linked billing, the beta Claude Platform OAuth feature in which a registered OAuth app charges requests to a linked customer, and Anthropic has limited it to billing customers, so each model request must bill a linked user profile (the record for a customer). For an organization under that limit, a profile linked to the organization that owns the app is billable only while the app's status is **Testing**. In any other status the Claude API refuses those requests with `linked_billing_required`, so the demo account stops working once the app leaves **Testing**.